A code-review bot has a fallback rule: when Claude Opus 4.8 returns a 429 rate limit error, resend the request to Claude Opus 4.6. The fallback fails just as often as the original call.

Both models draw on the same allowance. On the Claude API, certain models share one set of limits for requests, input tokens, and output tokens per minute (RPM, ITPM, OTPM):

- Claude Opus 5.6 and Claude Opus 5.5
- Claude Sonnet 5.6 and Claude Sonnet 5.5
- Claude Fable 5.1 and Claude Fable 5
- "Claude Opus 4.x": Claude Opus 4.8, 4.7, 4.6, and 4.5 (Opus 4.5 is deprecated on the Claude API)

The sharing extends to any limit increase or workspace rate limit. A fallback adds capacity only if it targets a model outside the group, such as Claude Opus 5, which has its own limits.